Brex already hosts its services and databases on Amazon Web Services (AWS), so implementing Claude in Amazon Bedrock was a natural extension that maintained its security posture, according to Brex software engineer Jin Shao. In Anthropic's case study, Shao said the integration lets Brex use AWS IAM for access control and keep all data processing within its existing security boundaries, which Shao called essential for handling sensitive financial information.